An admin who reconfigures a workspace's retention settings might expect previously stored requests and responses to disappear, but copies already kept aren't removed that way, and organization-level changes don't remove them either. These copies can sit in your own bucket or in Anthropic-managed storage, kept by workspaces set up to retain data. On Claude Models on Google Cloud (Anthropic managed), this behavior comes with access to Enterprise Frontier Safeguards, which is in beta.